Months after a run, a colleague writing a methods paragraph wants to know where each control sequence came from and which stretch of which chain was used.

With the PD-L1 sample of the binder-gauntlet skill in anthropics/life-sciences, that information is on file. Every sequence in the reference panel of controls is public. The script `fetch-sample.sh` downloads the entries, using only `files.rcsb.org` and `rest.uniprot.org`:

```bash
mkdir ~/binder-run && cd ~/binder-run
sh ~/life-sciences/binder-gauntlet/sample/fetch-sample.sh
```

The script also writes `controls/README.md`, which says which chain of which entry is which control. In the workflow, Claude then cuts the sequences from the fetched entries into `controls/panel.fasta` as its first CPU step, recording the chain and residue range for each record. The colleague can read those details from that file.